On her first day at a coding bootcamp's Ruby module, Hana had a fresh laptop, Ruby installed, and Claude Code open. She wanted code intelligence for her exercises, saw that there was more than one way to install the supporting software, and wondered which to choose.

The README of the ruby-lsp plugin settles it. That plugin, in Anthropic's claude-plugins-official repository, is a Ruby language server that gives Claude Code code intelligence and analysis. Of the two installation routes that it documents, the one marked "recommended" installs the server as a gem, meaning a Ruby package. It takes one command in the terminal:

```bash
gem install ruby-lsp
```

The other documented route goes through Bundler and involves editing a Gemfile. Whichever Hana picks, the plugin requires Ruby 3.0 or later.